The NIH/FDA clinical protocol template in Anthropic's clinical-trial-protocol skill (anthropics/healthcare repository) notes in Section 8.3.2 that the device regulations have no definition for a serious adverse event (SAE); its example SAE text comes from the drug regulations. Investigators of device studies should therefore develop an appropriate definition for their own study. The template says that definition could include an unanticipated adverse device effect, a term from 21 CFR 812.3(s), but that an SAE is broader.